Tana, as listed in the Claude marketplace, includes tools in three further areas beyond meetings and documents. Its page shows these names:

```
getTypes
manageTypes
manageSpace
manageAccess
getShareLink
listProposals
approveProposals
createAgent
createSkill
```

The first five relate to types, spaces and sharing. The next two, `listProposals` and `approveProposals`, relate to proposals. The last pair is named for creating agents and skills.